**Can I skip `mimeType` on MCP images and audio?**

*I've seen `mimeType` marked optional on MCP resources, so I assumed I could drop it from image and audio blocks too and just send the base64. Right?*

No. In the Model Context Protocol 2026-07-28 schema, `mimeType` is required on both `ImageContent` and `AudioContent`, alongside `type` and `data`. What you remember applies to other types: on `BlobResourceContents` and `ResourceLink`, `mimeType` is optional and given only if known.

So an image block needs something like `"mimeType": "image/png"`, and an audio block something like `"mimeType": "audio/wav"`. Keep in mind as well that a valid MIME type is not automatically accepted everywhere: different providers may support different image types and different audio types.